Someone registering or reporting a trial on ClinicalTrials.gov will meet the terms Primary Purpose and Outcome Measures, which differ from the words in the protocol itself. Primary Purpose corresponds to what the protocol calls Objectives, and Outcome Measures corresponds to Endpoints. This alignment is stated in Section 3 of `FDA-Clinical-Protocol-Template.md`, the NIH/FDA template held by the clinical-trial-protocol skill in the anthropics/healthcare repository.